`@anthropic-ai/sdk` 0.136.0 is the dividing line for how a TypeScript project attaches `eager_input_streaming: true` to a tool built with the beta `betaZodTool` helper for the Claude API. From that version on, the flag is an option inside the call. Earlier versions need it spread onto the tool object that the helper returns.

```typescript
import { betaZodTool } from "@anthropic-ai/sdk/helpers/beta/zod";
import { z } from "zod";

// 0.136.0 and later
const getWeather = betaZodTool({
  name: "get_weather",
  description: "Get current weather for a location",
  inputSchema: z.object({ location: z.string() }),
  run: async ({ location }) => `72°F and sunny in ${location}`,
  eager_input_streaming: true,
});

// Before 0.136.0: { ...betaZodTool({...}), eager_input_streaming: true }
```